`exitHandler`, `commonHandler` and `support_handoff` are the Zoom Virtual Agent bridge handlers listed by `build-zoom-virtual-agent`, a skill in the partner-built Zoom plugin for Claude (GitHub repository anthropics/knowledge-work-plugins). The skill says to register them when native orchestration is needed, so registration is conditional. It is the fourth step of the skill's common lifecycle pattern:

```
4. Register bridge handlers (`exitHandler`, `commonHandler`, `support_handoff`) when native orchestration is needed.
```